Which two models can a Go developer start from when trying the beta advisor tool on the Claude API? The choice is constrained: the model on the tool (the advisor) has to be >= the top-level model (the executor), and invalid combinations come back as 400 errors. The Go SDK example resolves this with `claude-opus-5-6` advising and `claude-sonnet-5-6` executing.

```go
anthropic.BetaMessageNewParams{
    Model:     "claude-sonnet-5-6",
    MaxTokens: 4096,
    Tools: []anthropic.BetaToolUnionParam{
        {OfAdvisorTool20260301: &anthropic.BetaAdvisorTool20260301Param{Model: "claude-opus-5-6"}},
    },
    Messages: []anthropic.BetaMessageParam{ /* ... */ },
    Betas:    []anthropic.AnthropicBeta{anthropic.AnthropicBetaAdvisorTool2026_03_01},
}
```